**An overview of every task in the current list**

For a view of all current tasks at once, the TypeScript Agent SDK has the `tasks` array returned by the `TaskList` tool. Entries show `id`, `subject`, `status` and `blockedBy`, and may show `owner`. A task's `description` and `blocks` are not part of this snapshot and are found in `TaskGet` output. Both tools need an opt-in from Claude Code v2.1.268 (SDK v0.3.268) on any model apart from Claude Opus 4.7, Claude Sonnet 4.6, Claude Haiku 4.5 and earlier ones.

```typescript
function unblocked(output: TaskListOutput) {
  return output.tasks.filter((t) => t.blockedBy.length === 0);
}
```